**Q: Weird one. I typed a new organization-wide spend limit for Claude Tag in admin settings, clicked elsewhere on the page like I always do, and the number didn't stick. What am I missing?**

Clicking away stopped saving the value. The Claude Code 2.1.292 release on October 6, 2026, changed two boxes on Claude Tag's spend limits page in admin settings (Claude Tag is Claude in Slack): the organization-wide spend limit and the default spend limit. They were changed to save only when you press Save or hit Enter, and not when you click away from the box. Type the amount again, then press Save or Enter to commit it. The same applies when you edit the default spend limit.